The formula reference in the comps-analysis skill (anthropics/financial-services) gives Excel patterns for financial calculations in a comparable company spreadsheet. A plain division produces a simple ratio such as a margin. An `IF` formula computes a ratio only when the denominator cell is positive and otherwise shows "N/A". `IFERROR` returns 0 to handle division by zero.

```excel
=B7/C7                   // Simple ratio (Margin)
=IF(B7>0, C7/B7, "N/A")  // Conditional calculation
=IFERROR(C7/D7, 0)       // Handle divide by zero
```